Before any offer goes out, Dele, a compensation partner at a retail chain, opens the pay-range spreadsheet and checks by eye whether the proposed salary sits inside the range for that level. It is slow, and a hiring manager is usually waiting on his answer.

The skill that matches this check is `/comp-analysis`, one of the 9 skills in the Human Resources plugin for Claude Cowork. Its job is to benchmark a proposed offer against your company's comp bands. With the plugin added, Dele opens the skill in Claude:

```
/comp-analysis
```

It differs from its sibling `/draft-offer`, which writes the offer letter with comp details and terms. Dele wants the comparison, so `/comp-analysis` is his pick. One condition applies: if his admin manages plugins, the Human Resources plugin may not be available to him yet.